If Anthropic has told a platform that its customers apply directly for Enterprise Frontier Safeguards (EFS), the platform needs neither the eligibility list nor the matching script. The usual eligibility check, marking and approval steps on Claude Platform give way to a separate flow for customers who apply to Anthropic. One requirement is easy to miss during organization setup: an earlier acceptance of the zero data retention (ZDR) terms doesn't carry over, so the platform accepts the EFS terms too.